**Q:** After I delete a credential from a Claude Tag Bundle, my cleanup job logs `id` from the response. A teammate says that's the wrong field. Who's right, and does updating behave the same way?

**A:** Your teammate is right. In the beta Claude Tag API for Claude Enterprise organizations, `DELETE /credentials/{credential_id}` removes the credential and reports its ID in `bundle_credential_id`. The SDKs spell that field differently: `bundleCredentialId` in Java, `bundleCredentialID` in PHP, and `BundleCredentialID` in C# and Go.

An update gives you more back. It uses the same path with another method, `POST /credentials/{credential_id}`, and the response is the updated credential itself. Both paths come after `https://api.anthropic.com/v1/organizations/claude_tag/bundles/{bundle_id}`.